A ski-rental network builds log labels with one rule: take the last part of each IAM role name and prefix it with `anthropic-efs-`. The rule works for three roles on its Enterprise Frontier Safeguards (EFS) customer-held Amazon S3 bucket and misses two others.

The label in question is the source identity, the `sts:SourceIdentity` value that Anthropic sets when it assumes a role in the customer's account. The EFS CloudFormation template accepts these values:

| Role suffix | Source identity |
|---|---|
| `-ingest` | `anthropic-efs-ingest` |
| `-read` | `anthropic-efs-read` |
| `-verify` | `anthropic-efs-verify` |
| `-media-erasure` | `anthropic-efs-purge` |
| `-maintenance` | `anthropic-efs-maint-manifest`, `anthropic-efs-maint-rewrite`, `anthropic-efs-maint-reclaim`, `anthropic-efs-maint-backstop` |

A lookup table should replace the rule, because `anthropic-efs-media-erasure` and `anthropic-efs-maintenance` are not values that those two roles accept.